**Q: I'm nervous about rollout. If we turn on Enterprise Frontier Safeguards, does it flip every team in our org at once? Some of them are still on Legacy ZDR.**

No, the change isn't organization-wide. On Claude Platform, you turn on Enterprise Frontier Safeguards (EFS) one workspace at a time. EFS is the beta Zero Data Retention (ZDR) offering in which Sealed Safety Data is written to storage you own.

Enabling it in one workspace leaves your other workspaces as they were, and that includes any on **Legacy ZDR**. Inside the workspace you do enable, EFS applies to every request to every model, so the workspace is the unit to plan around.